**Support status of a playground entry**

No support or maintenance is implied for an entry in claude-code-playground, the GitHub repository where Anthropic DevRel shares Claude Code setups, skills and demos. An entry is offered as-is as part of that repository and does not count as an official Anthropic product. Readers are directed to the root README and to LICENSE. These statements make up the closing footer of the entry template, `_template/README.md`, which authors copy into their entry's folder.